**Swapping the old npm package for the new one**

To get a TypeScript or JavaScript codebase off the Claude Code SDK, remove the old dependency before adding its replacement:

```bash
npm uninstall @anthropic-ai/claude-code
```

```bash
npm install @anthropic-ai/claude-agent-sdk
```

The commands alone do not finish the job. Import statements still point at the old package, `package.json` may still name it, and the breaking changes, such as the different default system prompt, need a review. Once those three follow-ups are handled, the project runs on the Claude Agent SDK.